Before viewing or steering a local Claude Code session remotely through Remote Control, a member of a Team or Enterprise organization may be required to verify their device. Verification becomes mandatory when the organization has switched on the beta feature Anthropic announced on June 25, 2026. That feature, which places device verification ahead of remote viewing and remote steering alike, is named Trusted Devices.